After deploying the CloudFormation stack or running the Terraform apply from the Claude Console's **Connect storage** dialog, you already have every IAM role that Anthropic needs for your Amazon S3 bucket. Manual role creation for customer-owned storage in the Enterprise Frontier Safeguards beta comes up in one remaining case. There you build one role per listed ARN and name it exactly as the ARN specifies. That case is the **Your own tooling** option of the **Create in AWS** step.